**Q: `AnthropicBedrock()` now throws a `ValueError` before I've even made a request. Doesn't it default to `us-east-1`?**

It used to. In `0.x` of the Anthropic Python SDK, the Bedrock clients `AnthropicBedrock` and `AsyncAnthropicBedrock` logged a warning and silently fell back to `us-east-1` when they couldn't find an AWS region. Version 1 requires a region and raises a `ValueError` at construction time when none can be found.

If `us-east-1` is the region you want, name it explicitly:

```python
client = AnthropicBedrock(aws_region="us-east-1")
```

You can also fix the error without changing the call, either by exporting the `AWS_REGION` environment variable or by configuring a region in your AWS profile.